For deeper material after a first run of Anthropic's computer-use-best-practices demo, new users are sent to the "Configuration" and "Effective caching and context pruning" sections of `README.md`. Just before that, they get to pick between two next steps: exploring the dev UIs, or trying the desktop tool with a warning that it controls their actual mouse and keyboard. This closing sequence is what Claude is instructed to follow in the last phase of the `first-run` skill in the claude-quickstarts repository.